**Design note: why our Claude API latency estimates need a measurement step**

Our planning spreadsheet predicts a task's wall-clock time with this approximation:

> task time = calls × time to first token + output tokens ÷ output speed + everything else

It is useful for deciding what to try first. It cannot declare a winner, because it is first-order. Two cases show the limit: a prefetch can end up delaying the first token, and a smaller model can complete the task later than the one it replaced. The formula shows neither outcome; a timed run does.

We also treat no latency lever, meaning any setting or design change meant to shorten the wait, as free. Prompt caching may save too few seconds to detect. A display setting may push back the first text, which worsens time to first visible output, the delay until the first text or the start of a tool call gives the user or application something to act on. A change to the agent loop may shorten the task or lengthen it.

Two checks precede any proposal. The first is ownership: which levers exist depends on the platform, and a service built on the Agent SDK or Managed Agents has many of them set by the framework, so each proposal states whether our code controls the lever in question. The second is quality: a faster result counts only when an eval shows the answers held up. Services that lack an eval get one by running `/claude-api build-eval`, and until then their changes remain proposals.